# Glossary of thinking terms in the Claude Messages API

**Thinking.** Reasoning that Claude can do in addition to writing its reply. It can help with very hard tasks. Whether it is always on, on by default or off by default depends on the model.

**Adaptive thinking.** The mode selected by `thinking: {"type": "adaptive"}`. Claude itself determines whether a request calls for thinking and how much.

**Effort.** The control for depth in adaptive mode, used in place of a token budget. It lives in `output_config` and not in the `thinking` object. The five levels, ordered from least thinking to most, are `low`, `medium`, `high`, `xhigh` and `max`. Check model support before choosing `xhigh` or `max`. These request fields combine both settings for Claude Opus 5.6:

```json
{
  "model": "claude-opus-5-6",
  "max_tokens": 16000,
  "thinking": {"type": "adaptive"},
  "output_config": {"effort": "medium"}
}
```

**`thinking` content block.** An entry that can appear in the response's `content` array ahead of the `text` blocks. It isn't guaranteed: under adaptive thinking, a request that needs no thinking can return without one. Filter on each block's `type` instead of assuming an index.

**Manual extended thinking.** The legacy mechanism, written `thinking: {"type": "enabled", "budget_tokens": N}`. Claude 4.7 and later models answer it with a 400 error.

**`budget_tokens`.** In manual mode, the number of tokens Claude aims to spend on thinking. It is a target, so treat it as guidance and not a hard ceiling. It counts the full thinking, not the summary in the response. Unless you use interleaved thinking, it has to be smaller than `max_tokens`, which leaves space for the reply.